Two build jobs at a food delivery company occasionally start together and publish the same new Claude add-on. One of them fails with a conflict, and the error handler crashes because it looks for an error code that is missing.

The Plugins API for Claude Enterprise organizations can send a `409` with no `error_code` from `POST /v1/organizations/plugins`. There are two possible causes. Another upload with the same name to the same marketplace may still be running, as with these overlapping jobs. Or the name may be held by a plugin that this API does not list.

The handler should accept the missing code and retry with backoff, waiting longer between attempts. If the `409` keeps coming for more than a few minutes, it should stop retrying, and the developer should change the manifest `name` and upload under that new name.